**The administrator's report to the operator**

The administrator's report completes the authorization server's setup for workload authorization grants from a self-hosted Claude Managed Agents deployment. It gives the deployment's operator the exact issuer URL, the token endpoint, the scope names, and the client ID if a client exists. It also says whether a service on those ports or on the MCP server's ports, an admin API for example, trusts the deployment's network.